**Comparing the analyst, reviewers and approver in Abo Fles**

The Abo Fles plugin in the Claude marketplace includes specialist reviewers, alongside a question judge, a git guard and a work memo. Its listing gives agents a side, which is a role such as Analyse, Verify or Approve. Five of the agents compare as follows.

| Agent | Side | What it examines | What it returns |
|---|---|---|---|
| `abofles-analyst` | Analyse | Bugs, risks and gaps; it also compares options | Ranked findings with a fix each |
| `abofles-cleancoder` | Verify, tag Clean | Naming, duplication, dead code, function size, module boundaries | PASS or FAIL with evidence |
| `abofles-compliance` | Verify, tag Compliance | PII exposure, consent, retention and deletion, audit trail, regulatory text | PASS or FAIL with evidence |
| `abofles-data` | Verify, tag Data | Pipelines, metrics, joins, double counting, backfills, freshness, data contracts | PASS or FAIL with evidence |
| `abofles-approver` | Approve (Fable workflow) | The plan, the diff, and the Verify and reviewer replies | PASS or FAIL with evidence |

The analyst differs from the other four in its output. It ranks what it finds and attaches a fix to every finding, while the others deliver a verdict backed by evidence.

Two agents carry a stated limit. The Clean Code reviewer's description specifies no behaviour changes, and the approver is read-only. The approver also has a fixed position: it is the final check before the receipt, which is the statement of real tokens and dollars that ends each task. Because the Verify and reviewer replies are among the things it weighs against the plan and the diff, it takes other agents' work as input.